Enterprise Frontier Safeguards (EFS) can cover a platform company's employees as well as its customers. A company that offers EFS to the customers it serves Claude to can also get it for its internal organization, a separate organization for staff use, under the same EFS terms. EFS is in beta and is available under the company's agreement with Anthropic, for example the Internal use only terms, the Commercial Terms of Service, and the Service Specific Terms.